The request line `GET /v1/agents HTTP/1.1`, followed by `Host: api.anthropic.com`, identifies a call that lists agents on the Claude API. The method is `GET`, the path is `/v1/agents`, and the host is `api.anthropic.com`. In the `ant` command-line interface, where agents sit in the beta namespace, the command that produces this request is `ant beta:agents list`. Adding the `--debug` flag makes the request visible on stderr:

```bash
ant --debug beta:agents list
```